`/infringement-triage`, a skill in the ip-legal plugin of Anthropic's claude-for-legal repository, lists quoting its outputs to counterparties among the things it does not do. The note attached to that entry is "Privileged if the header applies." The header meant is the work-product header that Claude prepends to the triage memo from the `## Outputs` section of the plugin's CLAUDE.md.